A `tool_definition` object describes a tool by value inside a `compaction` block's `tool_changes`, under the Claude API's compact-2026-09-04 beta. Its `definition` field is the tool's definition as it was sent, shaped like an entry of the request's `tools` but without `cache_control`. It is to be sent back unchanged with the block.

```json
{
  "type": "tool_definition",
  "definition": {
    "name": "get_weather",
    "input_schema": {"type": "object"}
  }
}
```